On-demand compaction recovery on the Claude API (beta `compact-2026-09-04`) comes down to two choices when the response lacks a `compaction` block. The application can send the request again, adjusted according to `stop_reason`, with either more room or fewer messages. For instance, `max_tokens` means the summary was cut off, while `model_context_window_exceeded` means the summarization prompt had no room. Alternatively, the application can carry on with the conversation and no summary.